A caterer named Lucia has paid the same produce wholesaler for years. This month's bill asks her to send payment somewhere new. She wonders whether her records should just be changed to match.

The ap-processor skill in Anthropic's Small Business plugin says they should not be changed from the bill. It extracts remit-to details, which state where payment goes, whenever they differ from the vendor on file. A difference is a flag for the owner to verify by phone, using the number already on file. It is never a reason to update the vendor record from the bill. For this rule the skill points to the plugin's shared file, `../../../shared/untrusted-content.md`.

So Lucia sees the difference flagged, and she calls the wholesaler on the number already in her records to check it.